**I haven't hooked up my email to anything yet, and I only need one message to one lead. I assume outreach-composer is no use to me until I connect a mailbox and have a whole list?**

Neither is required. When no mail connector is available, the outreach-composer skill in Anthropic's Small Business plugin runs draft-only, so you get copy that you can paste anywhere. It is meant for any case where outreach copy to prospects or customers is the deliverable, even a single message. Its description lists trigger phrasings such as "write this cold email," "draft a follow-up," "I need a sequence for this list," "nudge the people who didn't reply," and "write it but don't make it sound like a robot."